Wanting to use a tool that a skill does not list is not a dead end in Anthropic's Small Business plugin, whose per-skill connector lists are described as "the tested paths, not a wall." The added tool is treated as one more optional connector for that skill once it is connected, under unchanged approval gates. To get there, the smb-router skill first hands the owner to a skill that looks in the connector directory and then makes the connection through Zapier: `build-connector`.